**My script runs Claude Code non-interactively with `--advisor`. If the advisor is weaker than the main model, the run aborts, right?**

No, it starts anyway. When you launch Claude Code with the `--advisor` flag in non-interactive mode, and the run isn't a background session, an advisor less capable than the main model produces a warning on stderr instead of stopping the launch:

```text
"<advisor>" cannot advise "<main model>" (the advisor must be at least as capable as the main model). The advisor will not be used for the main model.
```

A script that wants to catch this mismatch should read stderr, because the run proceeds without the advisor on the main model. An interactive session handles this particular warning differently and writes it only to the debug log.